Docling MCP, the Docling team's document processing and analysis plugin in the Claude marketplace, is listed with the developer tier Verified. The marketplace explains the label this way: "Verified plugins come from developers whose identity Anthropic has verified." In the case of Docling MCP, the tier therefore indicates that Anthropic has verified the identity of the developer behind the plugin.